# Questions and Answers: When Does a Claude Messages API Error Need Anthropic?

The codes below come from `POST /v1/messages` in `error.details.error_code`, each with HTTP status 400.

**Our Claude Code requests return `claude_code_version_too_old`. Is that a support case?**
The fix is on your side. The installed Claude Code is older than the minimum version required by the requested model or by your organization. Update it, then retry.

**Does `organization_on_hold` mean we have an unpaid bill?**
No. The code is used when Anthropic has disabled the organization for trust and safety reasons, and organizations disabled for other reasons, billing included, do not get it. An `appeal_url` in the error, when present, tells the organization where to appeal.

**Customer-managed encryption keys worked before. Why do we now see `cmek_not_approved`?**
The code covers approval that was never given as well as approval that Anthropic has paused or withdrawn, for the organization, project or user profile the request applies to. Contact Anthropic if this is unexpected.

**What about `storage_not_approved`?**
It follows the same pattern for a different feature: keeping data in a customer-owned storage bucket. Approval is missing, paused or withdrawn, and Anthropic is the contact if that surprises you.

**Can we resolve `human_review_exemption_not_approved` ourselves?**
There are two routes besides support. The code means human review is off for the request and Anthropic has not approved that for the user profile the request names or, if no profile is named or attached to the workspace, for the organization. You can name an approved user profile or switch to a workspace with human review on. Contacting Anthropic support is the third option.